While building a cleanup report for a design agency's engineering team, Hana notices that some rows from Claude Code have deletion counts and others have blank columns. She wonders whether her collector is dropping fields.

The collector is fine. Claude Code's `claude_code.retention_sweep` OpenTelemetry event (v2.1.227 or later), logged for each run of the sweep that deletes data older than `cleanupPeriodDays`, has a `result` attribute with two values. `"complete"` means the sweep ran, and that event holds the counts. `"skipped"` means Claude Code couldn't safely work out the retention period and paused the sweep, so there are no counts to report.

Skipped events include `skip_reason`, which explains the pause. That attribute appears only when `result` is `"skipped"`. Hana can split her report on `result`: sum the counts from complete events and group the skipped ones by `skip_reason`.